**Q: Claude apps gateway with Google Workspace sign-in. Which OAuth client type, and what callback URL?**

Create an OAuth 2.0 web-application client and give it this redirect URI:

```
https://<gateway-host>/oauth/callback
```

Replace `<gateway-host>` with the gateway's TLS hostname, which in the Google Cloud example is typically an internal DNS name pointing at the load balancer. The redirect URI is the address that Google Workspace, acting as the identity provider, returns developers to after they authenticate. Claude apps gateway builds the `redirect_uri` it sends only from `listen.public_url` in `gateway.yaml`, so use the same hostname in both places. Have the client ready before you start deploying, because it is a prerequisite. In the example deployment its client secret is stored in Secret Manager.